Mei runs a popular open-source charting project where strangers file bug reports and send changes from their own forks. She would like an AI step to respond to these, and she has started sketching it with the Claude Code Base Action.

The README of anthropics/claude-code-base-action advises against that. A workflow that processes untrusted input, such as issues, fork pull requests or external comments, should use `anthropics/claude-code-action` instead. The README gives three reasons: that action provides actor permission checks, it restores project configuration from the base ref in PR contexts, and it is the supported path for those scenarios. The base action, by contrast, is a thin wrapper around Claude Code that enforces no trust boundaries of its own. Since Mei's inputs come from outsiders, she should build the workflow on `anthropics/claude-code-action`.